A group that reaches its Claude Enterprise spend cap can sometimes get back under it with no raise and no cut in work. Claude Academy illustrates this with the Platform group at its example company, Pluto. When Platform's increase request arrived, a review traced most of the spend to routine pull-request summaries handled by the most capable model. The cap stayed unchanged, and the fix was a lower default model on the Engineering role held by Platform's members. With an equal workload, the group's next month came in below the cap.